Retrying a refused Claude request on another model can happen in two places. If the provider supports server-side fallbacks, a PHP application sends the beta `fallbacks` parameter and the server handles it. If not, the Anthropic PHP SDK can repeat refused `->beta->messages` calls itself, except on `MantleClient` and `Foundry\Client`, which need a manual retry. The client-side component is `RefusalFallbackMiddleware`.